The `multiagent` argument of `anthropic_beta_agent`, the Anthropic Terraform provider's beta resource for a Claude Managed Agents agent, accepts an object with exactly one key. That key is a dated type name, `multiagent_20261001`. The settings `subagents`, `workflows`, and `advisor` sit one level below it. With this type, the agent can hand work to subagents, start workflow runs, and consult an advisor model. Here the agent may delegate to a researcher agent:

```hcl
multiagent = {
  multiagent_20261001 = {
    subagents = {
      enabled = {
        predefined_agents = [
          { agent = { id = anthropic_beta_agent.researcher.id, version = anthropic_beta_agent.researcher.version } }
        ]
      }
    }
  }
}
```